**Q: We haven't hooked up any legal research tools yet. Is there any point in running `/ip-legal:clearance`, and what would it search if we did connect something?**

You can still run it, with a narrower result. The `clearance` skill in the IP Counsel plugin of Anthropic's anthropics/claude-for-legal repository tells Claude to run its similar-marks search against whatever is connected: Solve Intelligence, CourtListener, Descrybe or another available MCP. When nothing is connected, the instruction is to say so in the output and proceed with the factor analysis only, which is the walk through the likelihood-of-confusion factors. Your memo would then state that no search tool was connected. Whether or not tools are connected, the result is a first-pass trademark triage and never a clearance opinion.